Narrowing an assistant to a single field, or to the documents of the end customer's own company, is not enough to make it non-promptable on Claude Platform. As long as users phrase questions freely and see Claude's answers as written, the offering is promptable. Reaching the non-promptable class requires that answers come solely from developer-controlled sources, that every reply be checked against those sources, and that all other requests be declined. These are the terms for a domain or company-data assistant.